Description of Study Intervention is the Synopsis field in the NIH/FDA clinical trial protocol template where the author describes what is being tested. Its content depends on the kind of intervention. For a drug or biologic, it includes the dose and route of administration. For a device, it describes each important component, ingredient and property, and the device's principle of operation. Anthropic's clinical-trial-protocol skill bundles this template.